**The deprecated `output_format` parameter and Claude citations**

`output_format` is the deprecated form of `output_config.format`, the Claude API parameter for structured outputs. Both spellings conflict with citations, the feature that returns the passages supporting each claim. When either parameter appears in a request where citations are enabled on any user-provided document, the API answers with a 400 error. User-provided documents here cover both `document` blocks and `search_result` blocks. Migrating from `output_format` to `output_config.format` therefore does not clear the error, because the newer parameter falls under the same rule.